An operations lead has account managers who give careful, individual advice to the biggest sellers, while small shops wait for generic replies. He wants to know whether other platforms have hit the same wall. Grab did, according to Anthropic's case study on the Southeast Asian super-app. Traditional support models could not efficiently serve Grab's diverse merchant base while keeping the advice personalized. Small merchants needed different support than more established ones, yet both deserved the same quality of assistance. The case study frames Grab's challenge as democratizing enterprise-level account management: making high-quality business recommendations available to every merchant partner, regardless of size, at any time of day, across the region's diverse markets and languages. Grab addressed it with the Merchant AI Assistant, a business advisor for merchants that is powered by Claude.